`validate_command` is Anthropic's sample Python check for commands requested through the Claude API bash tool. It tokenizes with `shlex.split`, refuses unparseable or empty input, requires an allowlisted first token, and refuses later tokens that are shell operators or begin with `$` or a backtick. It is a tripwire for obvious mistakes, not an enforcement boundary.

```python
import shlex

ALLOWED_COMMANDS = {"ls", "cat", "echo", "pwd", "grep", "find", "wc", "head", "tail"}
SHELL_OPERATORS = {"&&", "||", "|", ";", "&", ">", "<", ">>"}


def validate_command(command):
    try:
        tokens = shlex.split(command)
    except ValueError:
        return False, "Could not parse command"

    if not tokens:
        return False, "Empty command"

    executable = tokens[0]
    if executable not in ALLOWED_COMMANDS:
        return False, f"Command '{executable}' is not in the allowlist"

    for token in tokens[1:]:
        if token in SHELL_OPERATORS or token.startswith(("$", "`")):
            return False, f"Shell operator '{token}' is not allowed"

    return True, None
```